A systems engineer has downloaded the Claude installer file for his offline Ubuntu fleet and assumes that the package manager will refuse it if someone has tampered with it.

`apt` doesn't check the signature of a file that you download yourself. For the offline `.deb` of Claude Desktop on third-party (3P), the administrator does the check. On the internet-connected computer that fetched `claude-desktop-offline.deb` and its signature `claude-desktop-offline.deb.asc`, with `gpg` 2.4.1 or later, he imports Anthropic's signing key and verifies the package:

```bash
curl -fsSLO https://downloads.claude.ai/claude-desktop/key.asc
gpg --import key.asc
gpg --assert-signer 31DDDE24DDFAB679F42D7BD2BAA929FF1A7ECACE \
  --verify claude-desktop-offline.deb.asc claude-desktop-offline.deb
```

He proceeds only when `gpg` prints both a good signature from "Anthropic Claude Code Release Signing" and the asserted signer line with that fingerprint. He stops if the key is reported as revoked or expired.